Three kinds of legacy security tool each cover one stage of a typical attack on a company. Public data, which attackers harvest first, is monitored by threat intelligence tools. Impersonations built as lures fall to brand protection tools, and internal systems are guarded by endpoint tools. Anthropic's July 2026 article calls the attack sequence predictable but says this tooling protects a single slice at a time. The company it presents as joining the whole digital trust attack chain into one defense is Outtake.